An indie studio builds its desktop puzzle game's menus inside a game engine, with no web page anywhere. For the account screen, an artist cropped the AI provider's mark out of a screenshot, and it blurs on large monitors.

Claude Platform OAuth, a prerelease Beta Service that can change, supplies `claude-logo.svg` for Claude buttons built without HTML, as in mobile or desktop apps. It is an SVG with a single path:

```xml
<svg xmlns="http://www.w3.org/2000/svg" viewBox="0 0 24 24" width="24" height="24">
  <path fill="#D97757" d="..."/>
</svg>
```

The engine-drawn button takes the same colors and sizes as the web button. With 14-pixel text it is 40 pixels tall and shows the logo at 20 by 20 pixels. If the studio enlarges it, everything scales together except the 1-pixel border and the focus outline. The logo is also hidden from screen readers.